Before a workspace can use your bucket or key with Enterprise Frontier Safeguards, which is in beta on Claude Platform on AWS, the resource has to be added at the organization level. A bucket goes in through the **Connect storage** dialog and must pass **Test setup** first. A key gets registered with Anthropic under **Encryption keys**. To add either one, go to the Claude Console's Data retention page (`platform.claude.com/data-controls/retention`) and choose **Organization** at the top of it.